# Code review: a cleanup script for Claude Science on Linux

A colleague proposed this script for removing the Claude Science desktop app, which has closed now that Claude Science is part of Claude:

```bash
rm -r ~/.claude-science
rm ~/.local/bin/claude-science
```

**Comment 1: stop the app first.** Removal on Linux begins with `claude-science stop`, and deleting the command comes second. For the Linux version under Windows Subsystem for Linux (WSL), both are run in the Ubuntu terminal.

**Comment 2: the first line destroys work.** `~/.claude-science` is the data folder, and deleting it removes projects, artifacts, conversation history, environments and settings. Add the work to Claude at claude.ai/move-claude-science before touching the folder. The app can't get the folder back from your Claude account, so copy out any other files worth keeping too.

**Comment 3: another machine is not a backup.** By design, the app keeps work on the computer where it's installed, and each computer starts with its own projects. A laptop's projects stay on the laptop and never appear on the workstation automatically.

**Comment 4: don't assume the path.** If the command was installed somewhere other than `~/.local/bin`, `command -v claude-science` shows where it is.

**Comment 5: handle `command not found`.** When the shell reports that for `claude-science`, the cause is that `~/.local/bin` isn't on the PATH. Add it in the shell profile and open a new terminal before running the stop command.

Revised version, which removes the app and keeps the data:

```bash
claude-science stop
rm ~/.local/bin/claude-science
```

Deleting `~/.claude-science` stays a separate, manual step for after the work has been added to Claude. The app is no longer offered for download, so it can't be fetched again after removal.